Customer traffic and a company's own Claude usage can't share an organization when the company offers Enterprise Frontier Safeguards (EFS) on Claude Platform, even if each has a separate workspace. They need two organizations. The EFS card in the Verification Portal (portal.anthropic.com) includes setup steps that can create or link the one for the company's own use, called the internal organization. Once made, that link can't be undone.